Showing that age was a motivating factor is not enough under one employment template in Anthropic's claude-for-legal repository; age must have been the but-for cause of the adverse action. The remaining elements are that the plaintiff is 40 or older, is qualified for the position and experienced an adverse employment action. The claim-chart skill grounds this baseline in *Gross v. FBL Fin. Servs., Inc.*, 557 U.S. 167 (2009), and offers it, subject to confirmation against controlling law, for ADEA disparate treatment claims.